**I've wired up billing systems before and it always meant writing glue code. I assume getting Claude to read our Tabs data means building an integration first?**

Not according to Tabs's listing in the Claude marketplace, which says "no custom integration code required." You connect your AI tools to Tabs through the Tabs MCP connector, which works over the Model Context Protocol, and then ask your questions in natural language. The listing names Claude as an example of the assistants that can use it and offers an "Add to Claude" link. Once connected, the assistant can query your billing, revenue and contract data without an integration written by you.